**Q: What counts toward the client limit on a Claude Enterprise MCP tunnel, and is it per cluster?**

The limit covers the whole tunnel: at most three tunnel clients across all installs of the tunnel stack. It isn't three per cluster.

Each Helm pod counts as one tunnel client, and so does each Docker Compose host. On Helm, `gateway.replicaCount` sets the count for a cluster and is 2 by default. A Docker Compose host that you add runs one tunnel client.

So three Docker Compose hosts reach the maximum, as does one cluster at the default plus one host. Two clusters that are both left at the default would total four, which is over the limit, so lower `gateway.replicaCount` in at least one of them.